**Asking Claude to post in a shared channel from somewhere else**

A Slack user might ask Claude, from a different conversation, to post an update in a channel shared across an Enterprise Grid. If that channel's guest setting is **Restrict** and its membership can't be verified, Claude declines, closing its message with "shared across multiple workspaces and Claude can't verify whether it includes guests". Making the request from outside doesn't get around anything, because Claude Tag's guest check, the same one that blocks replies inside the channel, handles these requests as well.